# Case study: extracting every entry from a seed catalogue

A garden supplier wanted Claude to turn a long catalogue into one exhaustive structured listing, a job that might run past 128,000 output tokens. The developer chose extended output, a beta feature of the Message Batches API.

**Step 1: a dry run.** A submitted batch cannot be modified. Any change means canceling it and submitting a new one, and cancellation might not take effect at once. The developer therefore tested one request of the same shape with the Messages API to avoid validation errors, using a small `max_tokens` because extended output works only in batches. She also confirmed that the Message Batches API supports her model, a check that applies to every request in a batch.

**Step 2: the model.** Her template named Claude Sonnet 5.6. On that model and on Claude Opus 5.6, asking for more than 128,000 output tokens fails with or without the beta header, and the error might surface only when the batch ends. She switched to Claude Opus 5.5.

**Step 3: submission with the Python SDK.**

```python
import anthropic
from anthropic.types.beta.message_create_params import MessageCreateParamsNonStreaming
from anthropic.types.beta.messages.batch_create_params import Request

catalogue = "<the entire contents of the catalogue>"
client = anthropic.Anthropic()

message_batch = client.beta.messages.batches.create(
    betas=["output-300k-2026-03-24"],
    requests=[
        Request(
            custom_id="long-form-request",
            params=MessageCreateParamsNonStreaming(
                model="claude-opus-5-5",
                max_tokens=300_000,
                messages=[
                    {
                        "role": "user",
                        "content": "List every product with all of its attributes.\n\n" + catalogue,
                    }
                ],
            ),
        ),
    ],
)
```

`Request` and `MessageCreateParamsNonStreaming` both come from the beta modules. The header `output-300k-2026-03-24` raises the output cap from 128,000 to 300,000 tokens. The capped parameter is `max_tokens` in Python, `maxTokens` in Java and PHP, and `MaxTokens` in C# and Go.